An ID such as `activity_01Hq7ZtYc4Vb2NmKx8RsPd3W`, a timestamp, two organization identifiers, an actor, and a description of what changed on which control: those items make up a Security posture record from Anthropic's Compliance API Activity Feed. The matching fields are `id`, `created_at`, `organization_id`, `organization_uuid`, `actor`, `control`, `action` and `status`, among others. Every such record is a single activity inside the response's `data` array, and its `type` field reads `org_security_control_attestation_updated`.